# Anatomy of a tool in the Ruby MCP SDK

The Model Context Protocol (MCP) SDK for Ruby ships as the `mcp` gem, loaded with `require "mcp"`, and offers classes for server implementation and stdio transport. A tool, in MCP, is a function that the LLM can call. The Ruby SDK models each one as a class with three traits: it inherits from `MCP::Tool`, it describes itself through class-level declarations, and it keeps its logic in a class method named `call`.

The `get_alerts` tool from the MCP weather tutorial shows the pattern:

```ruby
WEATHER_TOOL_ANNOTATIONS = {
  read_only_hint: true,
  destructive_hint: false,
  idempotent_hint: true,
  open_world_hint: true
}.freeze

class GetAlerts < MCP::Tool
  extend HelperMethods

  tool_name "get_alerts"
  title "Get Weather Alerts"
  description "Get weather alerts for a US state."
  annotations(**WEATHER_TOOL_ANNOTATIONS)
  input_schema(
    properties: {
      state: {
        type: "string",
        minLength: 2,
        maxLength: 2,
        description: "Two-letter US state code (e.g. CA, NY)"
      }
    },
    required: ["state"]
  )

  class << self
    def call(state:, server_context: nil)
      # tool logic
    end
  end
end
```

The declarations give the tool its name, title, description, behavioral hints and input shape. The annotation constant sits outside the class because both tutorial tools share it: each only reads data from an outside service, the National Weather Service (NWS) API.

The line `extend HelperMethods` brings in a module that the tutorial defines for shared code: `make_nws_request`, `format_alert` and `error_response`. The first of these calls the API at `https://api.weather.gov` through `Net::HTTP`, sending a `User-Agent` header and `Accept: application/geo+json` with a 30-second read timeout. It returns nil for a non-success response or an exception.